**Triple Whale in its own words: two voices from Anthropic's case study**

Anthropic's case study of Triple Whale, an ecommerce analytics company that runs AI agents on Claude, quotes two employees.

**Anthony DelPizzo, Director of Product Marketing**, speaks to the problem and the customer. Triple Whale's position is that data fragmented across multiple platforms prevents brands from truly understanding their whole business and from making confident decisions. DelPizzo said the founders met these challenges firsthand while running a brand and believed from the company's origin that AI would solve them. The company's first step was a consolidated data platform that captured customer journey data through proprietary pixel technology and was then optimized for AI. That made possible MOI AI, named for Metrics, Optimization, and Intelligence, which grew into the suite of Claude-powered agents.

DelPizzo also described what the agents give customers. In his account, they automatically surface trends and opportunities that brands could not find by hand, so that small teams with limited resources can make data-backed decisions that once needed teams of dedicated analytics specialists.

**Maksim Gorev, AI Engineer**, speaks to the model. Triple Whale chose Claude 3.7 Sonnet as its default agent model, and Gorev said its workflows involve up to 150,000 tokens of dashboards and metrics. He said most AI models lose context on large volumes of numerical data, while Claude stayed accurate and, in Triple Whale's evaluations, "produced the most reliable results without distorting figures."

The case study pairs these statements with reported outcomes for early customers: increases of upwards of 50% in north star KPIs (key performance indicators) and a cut of over 70% in reporting time.